A data platform lead has built a Claude Code plugin for her company's pipeline repositories, yet few analysts know it exists. She has been posting reminders in chat and wishes the tool would surface by itself when someone works in a matching project.

Claude Code can suggest a plugin when a project matches it, and turning this on takes two people. As the marketplace owner, she edits the plugin's entry in `marketplace.json`, the catalog file of her plugin marketplace, and adds a `relevance` block containing the signals that identify the right kind of project. An admin then has to list her marketplace in `pluginSuggestionMarketplaces`. Until that second step happens, users see no suggestions from her marketplace, however well the `relevance` block describes their project. If analysts still see nothing after her edit, the admin listing is the thing to check.